`instructions` is the custom summarization prompt on the `compact_20260112` edit for threshold compaction in the Claude Messages API (beta header `compact-2026-01-12`), and it completely replaces the default prompt. A custom prompt should state what the summary must retain. Thinking blocks from before a `compaction` block, the block containing the summary, aren't carried forward, which leaves the summary as all the model has of that earlier work.